"What's the smallest change that lets our agent look things up online?" asks the operator of a knitting-pattern marketplace, whose yarn-substitution agent runs on a self-hosted Claude Managed Agents server.

Two lines in the server's settings file turn on the `web_search` and `web_fetch` tools, which are off by default:

```yaml
web_tools:
  enabled: true
```

Editing the file is followed by one more step: the operator applies the change. After that, each agent's own web search and web fetch restrictions determine what it can read, as on the hosted service.

The block assumes that the inference provider supports the tools and that any model gateway forwards both tool definitions unchanged. It also opens a path outward: search queries and fetched URLs can send session text to the inference provider's search service and to the sites that agents read.